Tomás is defining a data structure for a nightly job at a retail company. The job will store a snapshot of how Claude Code settings are distributed, and he needs to know which fields to expect before the first real response arrives.

The Claude API endpoint Get Claude Code Managed Settings Configuration, `GET /v1/organizations/claude_code/managed_settings/configuration`, returns a `BetaClaudeCodeManagedSettingsConfiguration` object with five fields. `type` is always `claude_code_managed_settings_configuration`. `mode` says how settings are served, `mode_updated_at` says when that last changed (or is `null`), `rbac_group_order` lists role-based access control (RBAC) Group IDs by precedence, and `rbac_group_order_version` versions that list.

```json
{
  "mode": {
    "type": "organization"
  },
  "mode_updated_at": "2019-12-27T18:11:19.117Z",
  "rbac_group_order": [
    "rbac_group_012rppKaSVsmTo6NqRDXQXNF"
  ],
  "rbac_group_order_version": "rbac_group_order_version",
  "type": "claude_code_managed_settings_configuration"
}
```

The endpoint is in beta for Claude Enterprise organizations only, and it requires the header `anthropic-beta: ce-claude-code-managed-settings-2026-10-06`.